**Q: I have an order-lookup tool that works today on the Claude API. What's the checklist for converting it to strict tool use?**

There are two changes, both in the tool definition. First, write a JSON schema for the tool's `input_schema`, staying within the subset of JSON Schema that strict mode supports. Second, add `"strict": true` as a top-level property, a sibling of `name`, `description` and `input_schema`:

```json
{
  "name": "lookup_order",
  "description": "Look up an order by its number",
  "strict": true,
  "input_schema": {
    "type": "object",
    "properties": {"order_number": {"type": "integer"}},
    "required": ["order_number"],
    "additionalProperties": false
  }
}
```

On a supported model such as `claude-opus-5-6`, a response whose stop reason is `tool_use` then carries an `input` that follows this schema. The flag can't go on the `computer_toolset_20260801` or `browser_toolset_20260801` entries, where it gets the request rejected.